A developer maintains an internal tool with a long list of small annoyances: a confusing error message, an awkward default, a misaligned button. None has ever ranked high enough to be scheduled. Anthropic's 2026 Agentic Coding Trends Report has a name for such items, "papercuts," which it describes as minor issues that improve quality of life but are typically deprioritized. Discussing Anthropic's internal research, the report says engineers reported fixing more papercuts because AI made addressing them feasible. It presents this as part of a wider pattern in which AI-assisted productivity shows up mainly as greater output volume. The developer can cite those engineers' reports when proposing that the team work through its list of small fixes with AI assistance.